A data engineer wrote a custom agent for Claude Code whose definition declares its own hooks and its own MCP servers. He launches it as the main session rather than as a helper, and wants to know whether those declarations will take effect.

They do, given a recent enough version. The declarations live in the agent's frontmatter, the block of settings in its definition, and Claude Code extended that frontmatter to main-thread agents, meaning agents started with `--agent`, in two steps. Version 2.1.116 made frontmatter `hooks:` fire when the agent runs on the main thread. Version 2.1.117 made frontmatter `mcpServers` load for those sessions as well.

```bash
claude --agent <name>
```

On 2.1.116 he gets the hooks; to have both the hooks and the MCP servers, he needs 2.1.117.